A TCA architect agent, a Swift developer agent, a Metal specialist and a code reviewer were among the agents that worked in parallel on different modules of one iOS app. Their multi-agent architecture was built with Claude's help, after the founder had used Claude to study how agent systems work and to find Apple APIs that could supply his stress-detection logic. The founder was Kostiantyn Vlasenko, and the app was Respiro.